The owner of a small bakery filmed a wide, three-minute clip of bread being shaped and wants a short piece for social media, with her logo, a caption and a music track she already has. With the VideoDB connector for Claude, these edits happen in conversation. It trims footage, adds text, images or existing audio tracks, and reframes video for Shorts and Reels. The audio it adds is audio that already exists, so she supplies her own track. When the edit is done, the result can be streamed, or she can request an MP4 export if she needs a file to upload. She would ask Claude to trim to the shaping, place the logo and caption, add her track, reframe for Reels and export an MP4.